During design reviews in an architecture studio's in-house app, one person sometimes presents two things at once. Tomasz, who maintains the app, keeps his records per person and loses track of which presentation just ended.

In the Zoom Video SDK, a user can have multiple active share actions simultaneously, and each `IZoomVideoSDKShareAction` represents one specific share stream. The `ScreenShareManager` example for Windows, in the Zoom plugin of Anthropic's knowledge-work-plugins repository, tracks shares by that pointer. Each active share becomes a `ShareSubscription` holding the share action, the user, the share type and an `isSubscribed` flag, stored in a `std::vector`. Lookup compares `sub.action == action`, and removal combines `std::remove_if` with `erase`:

```cpp
struct ShareSubscription {
    IZoomVideoSDKShareAction* action;
    IZoomVideoSDKUser* user;
    ZoomVideoSDKShareType type;
    bool isSubscribed;
};
std::vector<ShareSubscription> activeSubscriptions_;

void RemoveSubscription(IZoomVideoSDKShareAction* action) {
    activeSubscriptions_.erase(
        std::remove_if(activeSubscriptions_.begin(), 
                       activeSubscriptions_.end(),
                       [action](const ShareSubscription& s) {
                           return s.action == action;
                       }),
        activeSubscriptions_.end()
    );
}
```